Restoring access and telling the Anthropic account team immediately are the two actions a platform takes when its storage stops being reachable under Enterprise Frontier Safeguards (EFS, beta) on Claude Models on Google Cloud (Google managed). Delay has consequences. Records are lost if they can't be written within 72 hours, and affected end customers see their requests to EFS-covered models refused after a grace period of up to 24 hours. These are the rules for an unavailable EFS bucket.